**IZoomVideoSDKVideoSource**

`IZoomVideoSDKVideoSource` is the Zoom Video SDK interface for sending video from a virtual device. In the Linux guide of the partner-built Zoom plugin (Anthropic's knowledge-work-plugins repository), a `VirtualCamera` class implements five methods: `onInitialize`, `onStartSend`, `onStopSend`, `onPropertyChange` and `onUninitialized`. The first one supplies an `IZoomVideoSDKVideoSender*` for the class to keep. The instance must be set on the session context before joining.

```cpp
void onInitialize(IZoomVideoSDKVideoSender* sender,
                 IVideoSDKVector<VideoSourceCapability>* caps,
                 VideoSourceCapability& suggest) override {
    sender_ = sender;
}

// Set before joining
session_context.externalVideoSource = new VirtualCamera();
```